The CA certificate, `data/ca.crt` in the quickstart, is the file that a developer registers with an MCP tunnel. MCP tunnels are in research preview on Claude Platform, and CA stands for the developer's own certificate authority, which signs the proxy's server certificate. On the tunnel detail page in the Claude Console, **Add certificate** accepts either an upload of the file or its pasted contents. Afterward, the **Needs certificate** badge beside the tunnel's name disappears.